**Q: My mouse wheel crawls one line at a time in Claude Code's fullscreen mode. How can I speed it up? I switch between a regular terminal and a JetBrains IDE.**

In fullscreen rendering, Claude Code scrolls the conversation itself instead of leaving that to your terminal, so the speed is something you change in Claude Code. Run `/scroll-speed` to raise the number of lines per wheel notch and save the value. Alternatively, set the `CLAUDE_CODE_SCROLL_SPEED` environment variable.

The JetBrains IDE terminal is the exception. Claude Code applies its own scroll handling there, so neither `/scroll-speed` nor `CLAUDE_CODE_SCROLL_SPEED` has any effect in it.